**Most of our inventive work is buried in repos, tickets and team chat. Would I have to retype all that to get it into Lightbringer?**

According to Lightbringer's listing in the Claude marketplace, Claude can help with that step. The reasoning given is that Claude can use all of your connected tools in one conversation. It can therefore pull in engineering work that you've already done, namely code, design docs, tickets, and chat, and help you capture the inventive parts straight into Lightbringer, the patent and invention management plugin. The condition is the connection: this relies on the tools holding that engineering work being connected to Claude alongside Lightbringer, so that both are usable in the same conversation.